Dariela teaches high school chemistry and pays for a Claude subscription. Over the summer she started building a small quiz program of her own that calls Claude from code, and a colleague told her that some subscriptions now help cover that kind of use. She wanted to know whether this was true and when it began.

It is true for three plans. On October 7, 2026, Anthropic posted an entry in the Claude changelog titled "Monthly API credits now come with Max, Ultra, and Team plans." API credits are a balance for the Claude Platform, where people run apps and agents of their own. The announcement named Max, Ultra, and Team, so Dariela's first step is to check whether her subscription is one of those three. If it is, monthly Claude Platform credits are part of her plan.